An operations lead, Fatima, tells the developer of her team's assistant two things: she cannot see where a "deploy checklist" came from, and she cannot switch it off alone.

The developer can follow the illustrative host sketch in SEP-2640, the Model Context Protocol (MCP) Skills Extension (created 2026-04-23, status Final). A skill is a directory with a `SKILL.md` instruction file. In the sketch, the host application's UI shows one merged list of filesystem and MCP-served skills, with enable/disable per skill and with provenance, so Fatima sees which server supplied each one.

The model's context receives the same mix, limited to enabled skills. Each appears with its `name`, its `description` and its identity: the host's label for the originating server plus the `SKILL.md` URI. Name and description say what the skill is for, and the identity is what the model passes to load it.